During code review at a self-storage operator, someone flags a constant: the cost planner divides a lease's character count by 2.8. Nobody remembers where the number came from or how far to trust it.

It comes from Anthropic's legal summarization example for the Claude API. Running the example's prompt on its sample sublease agreement used about 105,000 input tokens on both Claude Opus 5.5 and Claude Haiku 5.5, which works out to roughly 1 token per 2.8 characters. Anthropic's cost estimate applies that rate to a 300,000-character agreement and lists 108,000 input tokens.

The reviewer can annotate the constant as a measurement from one sample document on those two models. Token counts on Claude Opus 5.6 can differ. For deciding whether a lease passes Haiku 5.5's 100,000-token price threshold, token counting with `claude-haiku-5-5` gives the answer.